**Timeline of the decisions recorded for the sample project tidewick**

These entries come from `00-maintainer-notes.md`, a sample data file for the Claude Managed Agents cookbooks, stored under `managed_agents/example_data/memory_distill/transcripts/` in the GitHub repository anthropics/claude-cookbooks. Despite that folder name, the file describes itself as notes rather than a transcript: a developer pasted them by hand from the tidewick team chat so that the memory would have them.

- **2026-01-14:** Python 3.11 remains the minimum version until at least the end of 2026. Pattern matching is allowed, but nothing from 3.12 yet.
- **2026-01-14:** Third-party dependencies are excluded permanently, tests included, so unittest is used and pytest is not (decision record 0001).
- **2026-02-02:** Station ids are lowercase kebab-case and also serve as file names. The maintainers declined a request to allow underscores.
- **2026-02-11:** The 0.x text data format is retired. `legacy_parser.py` stays only until a downstream user's two remaining 0.x files are converted, and then it gets deleted. Nobody should add callers.
- **2026-02-20:** Station files use local standard time all year, and the maintainers will not add daylight-saving handling to the library. A printed table showing daylight time will differ by an hour in summer, which is expected. If confusion continues, the fix is a README sentence, not code.
- **2026-03-03:** Releases are cut by hand with a changelog entry, a bump of `__version__` and a tag of the form `vX.Y.Z`. No CI publish step exists yet, and "set up publishing" is an open item with no owner.

One undated item closes the file and is marked as undecided: whether predictions should include the station's datum in their output. The maintainers lean toward yes.